**Troubleshooting: a Claude Tag Slack channel update fails**

*Applies to:* the beta Claude API endpoint Update Slack Channel, `POST /v1/organizations/claude_tag/slack_channels/{id}`, which changes the settings of a Slack channel set up for Claude Tag.

*First step.* Read the response body along with the HTTP status. The endpoint's own error codes appear in the field `error.details.error_code`. Several codes share a status, so the status alone does not identify the failure.

*The status is 400.* Check what kind of conversation the identifier points to. A group direct message takes no settings, and an attempt to update one returns 400.

*The status is 403.* Four codes come with this status:

- `api_key_scope_missing`
- `claude_tag_writes_not_enabled`
- `compliance_configuration_restricted`
- `organization_level_scoped_api_key_required`

*The status is 404.* The endpoint has two codes of its own here:

- `environment_not_found`
- `slack_channel_set_up_environment_not_found`

The second ends with the full text of the first, so a substring match on `environment_not_found` catches both. Compare the whole string when you need to tell them apart.

*The status is 409.* The code is `slack_channel_set_up_settings_conflict`.

*The failure matches none of these.* Like any method of the Claude API, Update Slack Channel can also return the general HTTP errors, so the seven codes above do not cover every possible failure.